The `cold-start-interview` skill runs setup for the litigation-legal plugin in Anthropic's claude-for-legal GitHub repository, interviewing the user and writing a practice profile file. Its list of things it does not do includes: "Read personal `~/CLAUDE.md` or other ambient context without asking." Under that instruction, Claude has to ask the user before it looks at that personal file or any other ambient context.